A balance of quality, speed and cost, together with strength in creative and narrative work, guided Pressmaster's choice of model for the bulk of its content generation. In the words of CEO Raoul Plickat, quoted in Anthropic's case study, the model "provides a strong balance between quality, speed, and cost efficiency, and it performs extremely well in creative and narrative contexts." He was speaking about Claude Sonnet 4.6.